**`was reconfigured to a different transport`**

A message beginning `server '<name>' was reconfigured to a different transport since this task was created` can appear on a Claude Code MCP task, which is a long job running on a Model Context Protocol server. To recover, restore the server's earlier connection settings, such as the URL, command, args, env, headers, or timeout, and then resume the session again. The job may still be running while the message shows in `/tasks`, and the message stays on the entry after contact returns.